# Decision guide: which cwc-makers component to invoke

The cwc-makers plugin for Claude Code onboards the M5Stack Cardputer-Adv from the Code-with-Claude Makers kit. It contains one slash command and two skills, and a user can invoke all three by name. The right choice depends on where the device stands.

**Starting from the beginning? Use `/maker-setup`.** This slash command, defined in `commands/maker-setup.md`, is the intended entry point. It clones the `moremas/build-with-claude` repository and runs the full onboarding.

**Working on provisioning? Use `/m5-onboard`.** The skill in `skills/m5-onboard/` is the complete provisioning playbook. It covers detecting the device, flashing it, installing apps and, in the README's words, "every gotcha". Within onboarding, the only physical step is pressing the download-mode button on the back of the device, and Claude walks the user through it.

**Already onboarded and changing apps? Use `/cardputer-buddy`.** The skill in `skills/cardputer-buddy/` is meant for iterating on apps after onboarding, and its listed tasks are push, tail and REPL.

**Want something new on the device? Ask for it.** Once onboarding is complete, a plain request such as a pixel pet, a weather ticker or a magic 8-ball is enough. Claude writes the MicroPython and pushes it to the Cardputer with no re-flash.

Typing a skill's name is not always necessary, because Claude also triggers the two skills automatically when they are relevant.